A program coordinator at a nonprofit, Luis, has just created a workspace in Claude Cowork for the annual fundraising campaign. He is looking at it and wondering which parts he has to fill in himself.

That workspace is a project, and it holds three things Luis can set up and one thing Claude builds for him. He can set up **instructions**, which work like global instructions but are scoped to this project. He can set up **scheduled tasks**, recurring runs that belong to the project and are created from a conversation inside it. He can set up **context**, meaning one or more folders or links Claude should work from. The fourth part is **memory**, which is what Claude learns from the conversations inside the project. Luis doesn't write the memory. It builds up over time as he works on the campaign there.